To have Claude organize files stored on a computer, work with a desktop application, or work in the browser through Claude Cowork, a user needs the Claude Desktop app installed. Those three kinds of work depend on it. People on macOS and Windows can install the app, and so can Linux users who run Debian or Ubuntu, where it is offered in beta.